**Draining status for an EFS bucket**

**Draining** is the status that a customer-owned Amazon S3 bucket shows under **Storage destinations** in the Claude Console once you've taken it off every workspace. It belongs to Enterprise Frontier Safeguards (EFS, in beta). Keep the bucket, and Anthropic's access to it, while this status lasts. Deleting the storage destination ends it, except on Claude Platform on AWS, where the bucket stays **Draining**. Don't remove Anthropic's access until the delete finishes or your Anthropic account team tells you to.